The Morning Consult plugin for Claude lets users ask questions across Morning Consult's syndicated data in four areas: brand, audience, industry, and economic. Those questions can also reach custom research that the user has conducted with Morning Consult, so the syndicated data and the user's own Morning Consult studies are available alongside each other.